Sending three million input tokens costs $12 USD with batch processing, $24 at the base rate, or $48 with fast mode. Those totals come from rates of $4, $8, and $16 USD per million input tokens, which apply to both Claude Fable 5.2 and Claude Mythos 5.2. The same three million tokens at the base rate of Claude Fable 5.1 or Claude Mythos 5.1, which is $10 per million, come to $30.